Whether a conflicts check must finish before a new matter is taken in, or can run in parallel with intake, is something in-house users of Anthropic's litigation-legal plugin (claude-for-legal repository) are asked at setup, along with how conflicts are run and by whom. They are also asked where matter documents are stored, with filesystem, Drive, SharePoint, Box, Gmail, CLM, DMS and eDiscovery as the listed locations, plus the default folder pattern for a matter and the way files reach outside counsel. Both sets of questions belong to the Landscape pillar of the `/cold-start-interview` skill.